**Q: I built a design system for Claude Design, but I'm not an Owner. Why can't I make it the company default?**

Creating a design system and distributing it need different permissions. In a Team or Enterprise organization, anyone with access to design systems can create one, which is why you could build yours. Only an Owner or Primary Owner can share a design system with everyone in the organization or set the default.

Ask someone in one of those two roles to do it. A design system carries your brand, typography, color palette, and component patterns into Claude Design projects, and the default one is preselected when people start a new design.